Editing a Claude API service account from a shell takes the account's ID in the URL, a JSON body, and a Bearer credential. That credential has to be an `org:admin`-scoped OAuth access token and not an Admin API key, even though the variable below is called `$ANTHROPIC_API_KEY`. The `anthropic-version` header may be left out.

```bash
curl https://api.anthropic.com/v1/organizations/service_accounts/$SERVICE_ACCOUNT_ID \
    -H 'Content-Type: application/json' \
    -H 'anthropic-version: 2026-10-21' \
    -H "Authorization: Bearer $ANTHROPIC_API_KEY" \
    -d '{"organization_role": "developer"}'
```

This command calls the Update Service Account endpoint and sets the role to `developer`.